**Writing an error handler for bad channel or workspace IDs in Claude Tag**

Error handling for the beta Claude Tag API (Claude Enterprise only) can give two different messages for ID problems. "This value isn't the right kind of identifier" matches an `id` that is invalid for its kind, which the API rejects with `400`. "This channel or workspace isn't one of ours" matches an `id` that is valid yet corresponds to nothing in the organization. For that second case the status code is `404`.